Jonas works in customer support and wants the company's internal plugins on claude.ai. They are kept on GitHub Enterprise Server (GHES), and he would rather not link a GitHub Enterprise account of his own just to use them.

Adding a plugin marketplace through claude.ai user settings depends on the user's own connection. The alternative is to ask an Owner to add the marketplace in the organization plugin settings. There, Anthropic's backend fetches and syncs the repository using the GitHub App created during admin setup, and nothing is needed per user once it is added.

The Owner does need their own GitHub Enterprise account connected to Claude, with read access to the marketplace repository, and the GitHub App must be installed on that repository. They select the GHES instance as the source. GHES support covers Team and Enterprise plans.